Logs from a container that has crashed are retrieved with the `--previous` flag:

```bash
kubectl logs <name> --previous
```

Running something inside a pod uses `kubectl exec`:

```bash
kubectl exec -it <name> -- /bin/sh
kubectl exec <name> -- env
```

Checking resource usage on nodes or pods uses `kubectl top`:

```bash
kubectl top nodes
kubectl top pods
```

All five are among the debugging commands collected in Kubernetes Operations, an example skill belonging to the enterprise-devops sample plugin that the plugin-dev plugin describes in the anthropics/claude-plugins-official repository.